**So I built a little dashboard on Claude's Plugins API that flags failed plugin updates by reading each plugin's scan result. Did anything change that I should worry about?**

Yes. On January 7, 2027, Git-synced updates to member-owned plugins became able to wait for their content scan, and the member keeps the version they already have in the meantime. Two kinds of Plugins API code need updating as a result: code that looks for failed updates in the plugin's scan result, like yours, and code that treats the newest version as the served version, meaning the one the member actually gets. The change reaches organizations gradually, so your organization may not show the new behavior yet.